**Q: If Claude is told to get the tests green, what stops it from just changing the tests?**

You have to put something in place, because an agent fixing code must not be able to weaken the check on that code. Claude Academy's AI-native SDLC playbook says the feedback loop, meaning the tests and other checks Claude runs on its own work, needs protecting and offers two ways to do it.

The first is a hook, an automated control on the agent's actions, that blocks edits to test files during a fix task. The alternative is handled by people: check the diff in review and reject any change that touches a test.